**How to confirm that Enterprise Frontier Safeguards storage is working on Claude Platform on AWS**

Enterprise Frontier Safeguards (EFS, in beta) is set up in three parts on Claude Platform on AWS: add cloud resources, turn EFS on for a workspace, and check the setup. This procedure is the third part, and it comes before any real traffic.

1. Send test requests to the workspace, keeping them free of sensitive data.
2. Open the bucket that you selected under **Sealed Safety Data storage**, the setting that tells Anthropic where to send prompts, responses, and model reasoning encrypted in Anthropic's format. Look for new objects under `slab/` or `safeguards-data/slab/`. They start to arrive once your bucket selection takes effect.
3. Note when the first new object lands and let 10 minutes pass. Real traffic waits until then.
4. In the Claude Console, go to the Workspaces page and select the workspace. Under **Data retention**, read the **Cases, transcripts** value. It should name the bucket that you picked under **Safety Case and Transcript storage**, where Anthropic sends Transcripts and Safety Cases for your team to read.

Step 2 proves nothing when another workspace already writes to the same bucket, because new objects there can't show that this workspace's change took effect. Ask your Anthropic account team before you send real traffic in that situation.

If step 4 turns up a missing value or a different bucket, hold real traffic and contact your Anthropic account team.